**Controlling how subagents are organized**

To get parallel verifiers, a skeptic pass and a single returned report from Claude Code, spell out that arrangement in the prompt. The Claude Cookbook fact-check does so in little more than a sentence of task and four numbered stages of structure, with lines such as "one agent per claim, running in parallel" and "Return this report as the workflow result." It opens with "Use a workflow to fact-check..." and then says "Structure the workflow exactly like this:". Prompts for dynamic workflows, the orchestration scripts that Claude writes and runs through the Workflow tool, describe the harness in this way.